# Worked example: a test-runner teammate in Claude Code

Mara keeps a subagent definition called test-runner. It has a `tools` list, a `model`, an `effort` and an `autoCompactWindow`, and persistent memory is enabled. She has turned on Claude Code's experimental agent teams with `CLAUDE_CODE_EXPERIMENTAL_AGENT_TEAMS=1` and uses in-process mode, where teammates are opened from the agent panel. Her session has the Task tools.

**Spawning.** She names the definition in her request to the lead session:

```text
Spawn a teammate using the test-runner agent type to run the checkout tests.
```

**Model.** Her prompt names no model, so Claude Code takes the definition's `model`. A split-pane teammate would get the same result.

**Tools.** The teammate is restricted to the `tools` list, with several additions. Persistent memory brings Read, Write, and Edit. Being in-process brings `SendMessage`, and because this session has the Task tools, Claude Code also supplies `TaskCreate`, `TaskGet`, `TaskList`, and `TaskUpdate`.

**Effort and compaction.** For this in-process teammate, `effort` is applied under the frontmatter effort rules. `autoCompactWindow` is applied under its own rules as long as Mara runs Claude Code v2.1.296 or later. A split-pane teammate would disregard `autoCompactWindow`.

**A follow-up.** The teammate finishes and stops. Later in the same session, Mara asks for a rerun and Claude messages the teammate. Claude Code brings it back, hands it any conversation saved for it, and uses the message as its next prompt. If the test-runner file lives in the project's `.claude/agents/` directory or an `--add-dir` directory, the definition is re-applied only when Mara has trusted the folder that the file is in.